About 30 minutes is how long an admin should allow for a new Intune app-protection policy to reach employees before testing Claude for Intune, Anthropic's managed iOS app for Enterprise organizations. The test is one employee signing in ahead of the wider rollout. Success means Microsoft Intune lists Claude for Intune for that person with the policy applied. To see this, open the Microsoft Intune admin center and go to "Apps," then "Monitor," then "App protection status."